**Directory submission portal: access and listing**

The directory submission portal, which Anthropic announced on September 25, 2026, is open to developers on paid Claude plans. It is the route into the Claude directory for plugins, the packages of MCP connectors, Agent Skills, or both that extend Claude. A developer builds the plugin, submits it through the portal, and the plugin is listed once it has been approved.